**My understanding is that the ai-governance-legal cold-start interview takes our vendor positions as we describe them and doesn't check them against the documents. Is that how it works?**

No. The cold-start-interview skill in Anthropic's claude-for-legal repository tells Claude to extract vendor positions from the seed documents (the policy, prior assessment, vendor agreements and tool lists you hand over) and to note gaps against the positions your team states. From the same documents Claude is also told to pull out policy commitments and prohibitions, the structure of the impact assessment, and the lists of approved and prohibited tools. Once the practice profile, the plugin's CLAUDE.md config file, has been written, the skill shows a summary and offers a first task.